**Q: Our support tooling has its own service account. Could it look up whether a Linked billing customer is still connected, so that it never touches the app's account?**

No, the call would come back `403`. With Linked billing in Claude Platform OAuth (currently a Beta Service), the status check and the unlink endpoint serve exactly one caller: the operator service account of the app whose client ID appears in `oauth_app_id`. Any other identity is refused, so the support tool's lookups have to be made as that account.

The kind of token matters as well. If the correct operator service account presents a token that's limited to one session, `GET /v1/user_profiles/{id}` and `POST /v1/user_profiles/{id}/unlink` still return `403`.